`/competitive-brief` creates competitive analysis briefs. It is one of the commands in Product Management, a plugin listed in the Claude marketplace on claude.com. Analyzing competitors is among the activities that the plugin's listing includes in the full product management workflow, next to writing feature specs, managing roadmaps, communicating with stakeholders, synthesizing user research, and tracking product metrics.